Leftover copies under `/mnt/memory/` result when a self-hosted Claude Managed Agents worker (beta) exits without running its teardown. Normally the worker deletes its working copy of a memory store upon finishing with the session, but an exit that bypasses teardown leaves the copy behind. Three related duties belong to the developer: cleaning up those copies, setting the permissions on that path, and isolating sessions that share a filesystem.